**"View last move" still shows an error for a design system I already cleaned up. Is my fix not registering?**

That list may simply be old. "View last move," in the Claude Design menu in Claude, shows the most recent organization-wide move from standalone Claude Design, no matter how long ago it ran, so a reason shown there may be out of date. To check the design system again, open it in the standalone version at claude.ai/design and click "Check" on the "Check whether this design system can move to Claude" card.